**Receiving calls instead of holding a line open**

Fatima operates a hosted code-review agent with a public web endpoint. She wants it to start when someone pushes to GitHub, but she does not want to keep a connection open to the Model Context Protocol (MCP) server or ask it repeatedly for news.

Webhook delivery in the MCP Events extension (SEP-3415, created 2026-10-05, for protocol revision `2026-07-28` and later) fits her setup. Her client calls `events/subscribe` to register a callback URL, which uses `https`. The server then POSTs signed events to that URL.

The registration runs under a TTL (time to live) that the client refreshes, so Fatima's agent needs to renew it to keep receiving events. Webhook support is optional and advertised per event type, so she should first confirm through `events/list` that the push event type offers it.